An engineer on a retailer's finance systems team exports last month's Claude spending on the second of each month and locks the figure in a ledger. A week later she reruns the export and gets a slightly different total.

Her export uses the cost and usage endpoints of the Claude Enterprise Analytics API, which apply to usage-based Enterprise plans and reflect only usage credits on seat-based plans. Data there usually appears within 4 hours of the usage it describes, though it might take as long as 24 hours. Values can also change afterward, and no fixed date exists after which a month's values become final.

Waiting for a particular day of the month does not guarantee a settled number. Her tool should allow 24 hours before expecting recent usage, treat stored totals as revisable, and fetch earlier periods again to pick up changes.